**Runbook: retiring a custom Agent Skill without the beta header**

This procedure covers removing a custom Skill (an uploaded folder of instructions, scripts, and resources) through the Claude API once requests no longer carry `anthropic-beta: skills-2025-10-02`.

**1. Assume that the delete takes everything.** `DELETE /v1/skills/{skill_id}` removes the Skill together with all of its versions. With the beta header, the same request was rejected with a 400 error as long as a version existed. That rejection is gone, so any tooling that counted on it to stop a mistake needs a check of its own, such as an operator confirming the Skill ID before the request goes out.

**2. Don't expect the SDK namespace to soften it.** After migration, a delete issued through `client.beta.skills` behaves like one issued through `client.skills`: a single call takes every version with it.

**3. Confirm the audit trail first, if you want one.** The Activity Feed of the Compliance API lists creations and deletions of Skills and Skill versions made from the Claude Console, a CLI sign-in, or a Developer API key. It records only while the organization's Compliance API is on. A deletion performed while it is off leaves no entry, and the entry can't be recovered afterward.

**4. Handle Skills that were emptied under the beta.** The beta allowed deleting a Skill's only version. A Skill left with no versions that way has no current version, so `GET /v1/skills/{skill_id}` answers with a 400 error and list responses skip it. A cleanup driven by the list will therefore miss it. Delete it by ID, which still works, or upload a version to make it visible again.